On Claude models with preserved thinking, thinking blocks (the parts of a response carrying Claude's thinking) stay valid only if what precedes them is left intact. Three changes break this:

- editing earlier messages
- rebuilding the system prompt or tools
- summarizing earlier turns in place

Any one of them invalidates every later thinking block, and the Claude API request can get a 400 error.